Claude Code, Anthropic's product for software engineering, is available in four forms: a terminal tool, a desktop app, a web interface and a mobile app. It also has integrations for GitHub and for popular IDEs like VS Code and JetBrains. The product is built for writing, debugging and shipping code.